Ten seconds is how long a screenshot waits on an unresponsive VNC server before failing, and all subsequent screenshots fail too until a fresh driver is constructed to reconnect. Separately, a `wait` call lasts as long as the model requests, with no upper limit. Both gaps are on the list of omissions for Anthropic's sample computer toolset driver. According to its README, most of that list is needed in production, and the SDK guide addresses each item. The driver is the example shipped with the Computer Toolset Quickstart in anthropics/claude-quickstarts.